The conversation beside a Claude Slides deck is the place to ask for changes to several slides, to their order, or to the look of the whole deck. Say which slides you mean, by number or by title, and Claude is designed to change only those. An example request is "Slide 4 is a wall of text. Turn it into a chart and one takeaway line."